**Q: Surely the safest custom skill asks for my approval at every single step? I'm thinking about the build-agent skill in Anthropic's Small Business plugin.**

The build-agent skill's gotchas file counts that as a mistake. An approval gate is a point where the skill stops for the owner's go-ahead, and a skill that asks nine times is slower than doing the task manually, so the owner stops running it.

The recommendation is to gate the sends and the ambiguous judgment calls, and to let reading, matching, computing and drafting run. Rather than approvals before pulling a file, matching, flagging, drafting and each email, the good example asks once:

```
6 chase emails, one per carrier, USD 2,340 in discrepancies, from your address.
Send them?
```

The file's summary is "One gate, at the consequential moment."